Eleven minutes pass between the moment a grant-writing service hands a brief to its Managed Agents session and the moment a draft returns. The developer can see his own outgoing calls in the monitoring tool, but the stretch in between is empty. He wants to know how many times the agent called the model and which tools it used.

The calls he already sees come from OpenTelemetry tracing in the Anthropic SDK, which covers the requests that his code sends. The missing part belongs to API tracing. It covers the session and the agent's work in it, such as the model requests and the tools that the API runs.

He sets up API tracing alongside SDK tracing. With both on, a request can seem to appear twice, because its SDK span and API span share a name. The span kind or `service.name` tells them apart.